A developer at a travel-booking company is auditing the Amazon S3 bucket that Anthropic writes to. He sees objects under `slab/` that seem old, and he wonders who is supposed to remove them and when.

The bucket is customer-owned storage for Enterprise Frontier Safeguards (EFS, in beta). On Claude Platform, Anthropic does this removal, deleting objects under `slab/` and `media/` through the maintenance role. An object under `slab/` isn't deleted until everything in it has passed its retention period. One with any content still inside that period stays.

His audit should also cover `safeguards-data/` if the bucket uses that prefix. The rules on what removes data, and on what protects object versions, apply equally to the same prefixes beneath it, such as `safeguards-data/slab/` and `safeguards-data/media/`. The developer should leave the objects that Anthropic writes as they are.